**We manage a lot of workspaces. My understanding is that I can either edit a Claude API telemetry destination's workspace list entry by entry or swap the whole thing at once, and that there's a cap on its size. Is that accurate?**

That's accurate on both counts. For an `include` or `exclude` destination in the beta Telemetry Destinations endpoints, you can add or remove a single workspace per call, or replace the entire list with an update to the destination. The cap is 1,000: one list holds at most 1,000 workspaces. The calls involved are:

```
POST   /v1/organizations/telemetry_destinations/{destination_id}/workspaces/{workspace_id}
DELETE /v1/organizations/telemetry_destinations/{destination_id}/workspaces/{workspace_id}
POST   /v1/organizations/telemetry_destinations/{destination_id}
```

The first adds one workspace, the second removes one, and the third is the update that can replace the whole list.